Back from two weeks of leave, a junior associate needs to recall who the other side is on a deal, what was decided while she was away, and where her scratch thoughts went. In the commercial-legal plugin of Anthropic's claude-for-legal repository, each matter has its own folder under `matters/<slug>/`, and the files split that information by kind. `matter.md` records the client, counterparty, matter type, key facts and overrides to the playbook. `history.md` is a dated log of events, decisions, drafts and reviews, which answers what happened in her absence. `notes.md` holds free-form working notes. An optional `outputs/` subfolder holds skill outputs for that matter. The `matter-workspace` skill is the part of the plugin that manages these folders.